`disabled` is the `--opt-in` value for the second of two steps that take an end customer off Enterprise Frontier Safeguards (EFS) on Amazon Bedrock, whether they leave or lose approval. The platform first sends their Claude requests without a project, and then runs:

```bash
aws bedrock put-trusted-access-program-project-enrollment \
  --program-identifier anthropic-efs \
  --project-identifier "$PROJECT_ID" \
  --opt-in disabled \
  --region us-east-1
```

Requests that go on naming the project afterward can fail with a 400 error. With EFS off, Amazon stores and reviews the customer's retained requests.